**PHP `RefusalFallbackMiddleware`: how the credit token shapes non-streaming results**

`RefusalFallbackMiddleware`, the beta refusal retry middleware in the PHP Claude SDK, treats non-streaming retries differently depending on whether they carried a credit token. A retry's error is raised, but a token-carrying retry that got a 400 error is first resent once without the token. A `fallback` block, which marks a handover between models, is added only for a retry that carried a token. In that case the SDK fills `usage.iterations` as well.